**Who gets dropped from a filtered audience by default in Common Room contact-actions?**

For filter runs, the contact-actions skill tells Claude to add four exclusions unless the seller says otherwise, and to list the ones it added. Customers are removed for net-new outreach. Teammates are removed. Unreachable contacts are removed, meaning those without the email that a sequence needs or the phone that a call list needs. Contacts sent to a sequence in the last 30 days are removed too, where the workspace exposes that as a filter. If an exclusion can't be expressed as a filter in the workspace, Claude is to say so instead of skipping it silently.